# Questions and answers: MCP tunnel problems that call for waiting or checking access

These answers concern MCP tunnels in Claude Enterprise, which route connector requests from Claude to an organization's MCP servers.

**I corrected my OAuth metadata. How do I flush Claude's copy?**
You can't. Claude keeps a saved copy with no means of clearing it, and your change applies when Claude next reads the metadata during a sign-in.

**How long is the wait?**
With a Tunnel OAuth configuration or split metadata, two of the methods for finding OAuth endpoints, Claude stores the MCP server's metadata and the authorization server's metadata as a pair. If both can be read, a sign-in refreshes both once the copy is older than 5 minutes.

**I fixed `resource` an hour ago, and nothing changed. Why?**
One of the two reads may be failing. When either read fails, Claude can rely on the saved copy for as long as 24 hours, which holds back a correction to either document.

**Does the saved copy override the endpoints in my Tunnel OAuth configuration?**
No. The issuer and endpoints in that configuration are unaffected by the copy.

**I wanted to check the tunnel, but Organization settings in claude.ai has no Tunnels page. What now?**
Verify that your role is Owner or Primary Owner, that the organization is on the Enterprise plan, and that no compliance configuration rules out tunnels. When all of that checks out, request access to MCP tunnels from your Anthropic account team. The same steps apply if the link lands on a different settings page.

**The Tunnels page loads but offers only archiving and revoking. Is it broken?**
No. An organization that has lost the use of tunnels sees exactly that.